The **Default spend limit** in Claude Tag applies to each Slack group DM. Work that Claude does in a group DM is therefore capped twice: by the organization's spend limit, which is the monthly cap on Claude Tag's use of the organization's usage balance, and by the **Default spend limit**. Channel work follows a different pairing. It is capped by the same organization spend limit, plus any per-channel limits that have been set.